Keeping up with a support queue, and at the same time tying Claude's insights to real conversations with customers, is the benefit that one Claude Marketplace listing on claude.com claims for its integration. The claim comes from the listing for Pylon, an integration that gives access to Pylon's customer support platform directly from Claude so that users can search, manage, and resolve customer issues.